A beekeeping-supply shop has a calendar reminder that says "run the supplier-price agent", and the developer keeps dismissing it. The job should start by itself at the end of each week.

Claude Managed Agents (beta, header `anthropic-beta: managed-agents-2026-04-01`) handles this with a deployment, a resource that fires sessions on a schedule. A session is one run of an agent. The CreateDeployment body has two required fields, `agent` and `environment_id`, and a `schedule` object sets the fire times:

```json
{
  "name": "Supplier price check",
  "agent": "agent_abc123",
  "environment_id": "env_abc123",
  "initial_events": [
    { "type": "user.message", "content": [{ "type": "text", "text": "Compare this week's supplier prices." }] }
  ],
  "schedule": { "type": "cron", "expression": "0 20 * * 5", "timezone": "America/New_York" }
}
```

That cron expression means 20:00 on Fridays, New York time. The Python and TypeScript SDK method is `client.beta.deployments.create`, which adds the beta header automatically.